**Letting the user switch music and subtitles back on**

So that a user can see and reverse the choice to suppress a music track and burned-in captions, Claude lists both settings in the plan summary for a Seedance reference-to-video (R2V) video. They appear as the flags "music: off" and "subtitles: off", and the user is free to flip them. This instruction comes from the QuickDesign skill, in its reference file `no-music-no-subtitles.md` in the GitHub repository anthropics/claude-plugins-community.